**Where do I tell Claude Code how to run our tests and which CI checks matter when it's watching pull requests in our repo?**

Save the instructions at `.claude/skills/steward/SKILL.md` in the repository's top folder. They apply to watches, the ongoing pull request work that starts after `/ship`'s review or with `/steward`. PR Steward, the separate agent that an organization sets up, reads this file too.

Three limits apply. Claude can skip a line that installs or downloads something. The file doesn't change what Claude Code blocks during a watch. And if you create or edit the file yourself while a watch is running, that watch ends.